**The `document` block and resize control**

The `document` block, which carries PDFs in a Claude Messages request, does not accept the `transformations` field. That field is what lets an image block reject resizing through `"oversized_image": "error"`. PDF pages are rasterized (converted to images) server-side at dimensions you don't control. An image block nested inside a document's content is different: it takes `transformations` just as any other image block does.